**Q: I'm the new compliance lead at a health system, and IT wants Claude in Slack. What's the overall plan for keeping patient data away from it?**

Claude Tag is the Claude app that works in Slack channels, and it isn't covered by Anthropic's Business Associate Agreement, so protected health information (PHI) has to stay out of everything it can read. The approach has three parts:

1. Limit Claude to channels approved as PHI-free. This needs an Enterprise plan.
2. Turn off direct messages, so Claude is reachable only in channels.
3. Connect only tools that are free of PHI.

Anthropic describes how to configure this, but that guidance is not legal advice. Review the setup with your legal and compliance teams before Claude is turned on.